Dreams address memory clutter in Claude Managed Agents and are available as a research preview on the Claude API. A dream does three things to the contents of an agent's memory store: it merges duplicate entries, swaps stale or contradicted entries for the latest value, and surfaces new insights. The clutter arises because agents write to memory locally and incrementally while working, so repeats, contradictions and outdated notes accumulate as sessions add up.